The `retry-after-ms` header tells a client how long to wait after a list request times out on a self-hosted Claude Managed Agents server. Under load, the server holds the request for as long as 60 seconds and then responds with a `529` error. Retry once the time in the header has passed. Smaller pages, or fewer requests sent at once, reduce the load.